**Odd one: I found a `claude.exe` entry in the Windows Error Reporting exclusions that nobody on my team created. I deleted it and it came back. Does that mean I can skip setting it myself?**

Claude Desktop on third-party (3P) can write that exclusion value itself. It writes under `HKCU`, and with the `.msix` package it also writes under `HKLM`. A value that the app writes returns after deletion, the next time the app or its Windows service starts, which explains what you saw. Uninstalling the app leaves the values in place.

Don't skip your own step, though. To be sure that a device has the value, set it yourself: a `claude.exe` `REG_DWORD` value of `1` under `HKLM\SOFTWARE\Microsoft\Windows\Windows Error Reporting\ExcludedApplications`, in the 64-bit registry view.